Content that disappears from a Claude API transcript with no substitute left behind has been pruned, and pruning is the job of context editing (beta `context-management-2025-06-27`, strategy types `clear_tool_uses_20250919` and `clear_thinking_20251015`). If a summary is what you want instead, you are looking for a different feature, compaction. Compaction is identified by the type `compact_20260112` and the beta `compact-2026-01-12`, so do not confuse those two values with the context editing strategies.